**I switch between iTerm2 and VS Code's terminal on macOS. How do I get Claude Code's Option shortcuts working in both?**

Each one needs its own change, since most macOS terminals don't send Option as a modifier by default.

In iTerm2, open Settings → Profiles → Keys → General and set both Left Option key and Right Option key to "Esc+".

For the VS Code terminal, add this line to your VS Code settings:

```json
"terminal.integrated.macOptionIsMeta": true
```

Once these are set, Claude Code shortcuts that use Option, such as Option+Enter for a newline and Option+P to switch models, work in both places.